For Kubernetes, Workload Identity Federation offers a route to the Claude API on several kinds of cluster. EKS on AWS can supply projected service-account tokens, AKS can use Entra Workload ID, and self-managed or on-premise clusters can present projected service-account tokens. SPIFFE is covered too: workloads holding JWT-SVIDs can federate from SPIRE, Idira Secure Workload Access, or another conformant issuer. In each case the token is exchanged for a short-lived Anthropic access token.